A developer at an architecture practice wants to watch Claude tidy up drawing folders through a graphical file manager. Her first idea is to point a script at her workstation's own screen, where her real projects are open.

Claude's computer use tool requires a sandboxed environment, and Anthropic's computer use reference implementation shows how to set one apart. For security and isolation, it runs the whole computing environment inside a Docker container: the virtual display, the Linux desktop, the applications, the tool implementations that carry out Claude's requests, and the agent loop that passes actions and results between Claude and the desktop.

She can still see what happens, because the container has port mappings for viewing and interacting with the environment. The code, Dockerfile included, is in the `computer-use-demo` directory of github.com/anthropics/claude-quickstarts.